**The `speed: "fast"` setting**

`speed: "fast"` is the setting that turns on Fast mode for Claude Fable 5.2 through the API. A developer sets it on a Messages API request:

```
speed: "fast"
```

Fast mode, announced for Fable 5.2 on November 9, 2026, speeds up the model's output by as much as 2.5 times and costs $16 per million input tokens and $80 per million output tokens.